**Two session identifiers that look alike**

Each saved chat in Claude for Excel, PowerPoint, Word, or Outlook has an ID kept by the add-in, and that ID travels with the chat's model requests. An administrator comparing it with `session.id` on the OpenTelemetry spans at a custom collector will find different values, so one cannot stand in for the other when correlating records. In Claude for M365 model requests, the per-chat ID is the `session_id` key, located inside `metadata.user_id`.